Can an agent notice that a customer with uniformly good usage numbers is about to lose its executive sponsor? Anthropic's Agent SDK workshop tests this in its account-intelligence breakout. The customer in question pays $3,200 in monthly recurring revenue on the Growth plan and has 30 days left before an April 5 renewal. An agent passes by surfacing the sponsor's departure despite the healthy metrics. This edge case is Pelledryn Data Sciences, account A-2201.